While drafting a newsletter, an advisory firm's marketing coordinator writes that the firm now uses "an AI assistant recommended by Schwab." The managing partner asks him to check whether that phrase is accurate.

It is not. The firm uses the Schwab Advisor Services connector, which connects Schwab Advisor Center information to Claude. The connector's listing states that third-party providers and AI tools are independent from Schwab and "are not operated, supervised, endorsed, or recommended by Schwab." The connector transmits authorized Schwab data to approved third-party tools and AI services, but the listing makes clear that Schwab neither runs those tools nor recommends them. The coordinator should drop the claim. For additional disclosures, terms and information, the listing directs readers to SchwabAdvisorCenter.com, where he can read further before rewriting the sentence.